`media-erasure`, `verify`, `transcripts` and `review` are the four IAM roles that can delete permanently in an Amazon S3 bucket used for Enterprise Frontier Safeguards (beta) customer-owned storage. Each is confined to its own area. `media-erasure` removes object versions under `media/`, `verify` removes test objects and their versions under `verify/`, `transcripts` removes Transcript versions under `transcripts/`, and `review` removes Safety Cases, summaries and Safety Notices. The `maintenance` role is different: it adds delete markers and never removes an object version.